Claude Tag gives Claude, as a member of a Slack workspace, the context of the channel it has been added to. Before Claude answers a tag, it has read that channel. Its reply can therefore refer to and build on messages already posted there, for example when a teammate asks about the channel's recent work.